# How to prepare and distribute the learner workbook

These steps are for trainers in the Claude Academy course AI Fluency for pK-12 Train the Trainer. The learner workbook is the fill-in companion that workshop participants use.

1. **Open the workbook's page on Claude Academy.** The workbook appears on the page itself, so you can work with it there.
2. **Try it yourself first.** Going through the workbook on your own is the step that comes before downloading anything for your learners.
3. **Scroll to the bottom of the workbook.** The download buttons are located there, and they offer two formats, an HTML file and a PDF.
4. **Pick a format.** Download the HTML file when you want a fillable copy that you can send by email or post for participants. Download the PDF when you want a version to print.
5. **Pass it to your learners.** Email or post the HTML file, or hand out printed copies of the PDF.

One detail is worth telling participants when you distribute the workbook: whatever each learner enters as a response stays on that learner's own device.

The order of the steps matters most at step 2. A trainer who goes straight to the download buttons has skipped the first instruction for using the workbook, which is to try it personally before passing it on.